**Q: I'm moving a script from Claude Platform on AWS to Google Cloud (the Anthropic managed option). On AWS I passed the workspace as a header when fetching a vault credential. Where does it go now?**

It moves into the URL. On Google Cloud (Anthropic managed), the beta Retrieve a Credential call goes to this address:

```
https://claude.googleapis.com/v1/projects/$ANTHROPIC_GOOGLE_CLOUD_PROJECT/locations/global/workspaces/$ANTHROPIC_GOOGLE_CLOUD_WORKSPACE_ID/invoke/v1/vaults/$VAULT_ID/credentials/$CREDENTIAL_ID
```

Both the project (`$ANTHROPIC_GOOGLE_CLOUD_PROJECT`) and the workspace ID (`$ANTHROPIC_GOOGLE_CLOUD_WORKSPACE_ID`) are path segments, with `locations/global` between them. After `/invoke` comes the standard endpoint path, `/v1/vaults/$VAULT_ID/credentials/$CREDENTIAL_ID`. The Google Cloud sample request doesn't send the `anthropic-workspace-id` header that the AWS sample uses.